The Claude in Chrome side panel kept its sessions separate from those in the Claude apps until the change that Anthropic announced on August 12, 2026. Under that earlier arrangement, context and conversations did not carry between the browser extension and the apps. The separation ended when the side panel began running a Claude Cowork session.